**Q: I'm a new admin and our ops team handed me a collector URL and a bearer token. Where do I put these so Claude Cowork sends them events?**

Both go into the OpenTelemetry settings for Claude Cowork, available on Team and Enterprise plans:

1. Go to **Organization settings > Cowork**.
2. Enter the collector URL as the **OTLP endpoint**.
3. Select the **OTLP protocol** that the collector uses, either HTTP/JSON or HTTP/protobuf. Ask your ops team which one applies.
4. Add the **OTLP headers** required for authentication, which is where the bearer token belongs.
5. Save the settings.

Events begin flowing to the collector immediately. The authentication headers you enter are encrypted at rest on Anthropic servers.